**Q: Playwright plugin for Claude: what browser actions does it cover?**

The Claude marketplace listing for Playwright MCP, Microsoft's browser automation and end-to-end testing server, names eight key capabilities:

- navigating to URLs
- clicking elements
- filling forms
- handling file uploads
- managing browser dialogs
- taking screenshots
- generating PDFs
- running custom Playwright scripts

The first five are ways of operating a web page. Screenshots and PDFs are outputs that the plugin can produce, and the last item means that Claude can run custom Playwright scripts in addition to performing individual actions such as clicks and form fills.